**Rollout checklist: limiting Claude Code to managed instructions at launch**

Administrators can set Claude Code's **Project instructions** option, which selects the instruction files Claude reads, to `managed-only` across a fleet. Work through these checks first.

**Know what loads.** At launch, Claude gets the organization's managed `CLAUDE.md` and auto memory, meaning the notes Claude keeps for itself. It leaves out project, local, and user `CLAUDE.md` files, `.claude/rules/` files, and all `AGENTS.md` files.

**Know the exception.** The exclusion isn't total. A subdirectory's `CLAUDE.md` and `.claude/rules/` files still load on demand, and so do path-scoped rules.

**Place the entry correctly.** The value lives in `pluginConfigs`, under the ID of the built-in plugin that reads `AGENTS.md`. Claude Code takes it from managed settings, `~/.claude/settings.json`, or a `--settings` file, and disregards it in project and local settings files.

**Match the key to your versions.** Releases before v2.1.285 knew the plugin as `agents-md@builtin` and ignored `cc-plugin-agents-md@builtin`. From v2.1.285 on, either ID works. When earlier versions read the same file, use the older ID:

```json
{
  "pluginConfigs": {
    "agents-md@builtin": {
      "options": { "instructionFiles": "managed-only" }
    }
  }
}
```

**Account for teams that use `AGENTS.md` instead.** For groups on a value that reads `AGENTS.md`, version still matters. Direct reading needs v2.1.277 or later, and before v2.1.281 some sessions, for example on Amazon Bedrock or with telemetry disabled, read only `CLAUDE.md` files. Update those installations, or import the file from a `CLAUDE.md` with `@AGENTS.md`.